A community theater's props-sourcing agent was saved in spring with an auction site among the domains it may read. In autumn, the operator of the self-hosted Claude Managed Agents server added `web_tools.allowed_domains`, a server-wide setting that limits every agent to listed domains and their subdomains, and left the auction site off the list. The stage manager now wants to start a session.

The agent conflicts with the server-wide web tool limits, and it should be updated before anyone starts sessions with it. Here that means editing the agent's own web search and web fetch restrictions so that they no longer list the auction domain.

The server refuses to save an agent that conflicts with its limits, so the edit has to remove the conflict fully. After adding or tightening `web_tools` limits, the operator should check existing agents for conflicts of this kind.